Ingrid manages laptops at an engineering firm, while another team owns the compute servers and installs its own Claude Code configuration on them. She blocked remote sessions on unsandboxed servers, but sessions on those machines still run.

Her Claude Desktop key `sshHostSandboxUnavailable` is `refuse`, yet Claude Code managed settings on an SSH host replace her policy unless `parentSettingsBehavior` there is `"merge"`. Settings supplied by a policy helper replace it regardless of that value. Once her policy is replaced, `refuse` takes effect only if settings on the host turn a sandbox on. She asks the server team to set `"merge"`, knowing it applies to every application that starts Claude Code under those settings.

She also checks for server-managed settings and settings from a Claude apps gateway, which can replace her policy on every host, including one without managed settings or one that sets `"merge"`.